**I assumed a widget can't cost me anything while the Claude app is closed. Is that right?**

No. A custom widget made with Claude for iOS (in beta on Pro, Max, and Ultra) can spend money in the background. Once you're past your plan's usage limit, new widgets, changes, answers from Claude, and the safety checks that Claude can run on a widget's actions all draw on your usage credits if credits are turned on. This happens even while the app is closed. If you turned on auto-reload, it can buy more credits.

You have two ways to stop the spending. Delete the widget and check Scheduled for its task, or turn off usage credits in Settings > Usage.